**Q: I assumed the ralph-loop plugin tracks its loop in a JSON state file, with the prompt stored somewhere separate. Is that how it works?**

No, both live in one markdown file. The plugin-settings skill, part of the plugin-dev toolkit in anthropics/claude-plugins-official, cites ralph-loop as a real-world example of its settings pattern. The plugin keeps its loop state in `.claude/ralph-loop.local.md`. The YAML frontmatter, the block between the `---` markers, carries three fields: `iteration`, `max_iterations` and `completion_promise`. The markdown body below it holds the task prompt. The skill's example looks like this:

```markdown
---
iteration: 1
max_iterations: 10
completion_promise: "All tests passing and build successful"
---

Fix all the linting errors in the project.
Make sure tests pass after each fix.
```